**I'm new to all this and on the free version of claude.ai. The QuickDesign connector never shows up for me. Am I missing a step?**

More likely it is your claude.ai plan. The QuickDesign skill's MCP troubleshooting guide says that when the connector never appears, the likely cause is that claude.ai's custom-connector feature is plan-gated to Pro, Max and Team. A custom connector is how claude.ai reaches QuickDesign's remote MCP server. The guide's advice for free-tier users is to take the CLI path instead, which means running the `quickdesign` command-line program on your own machine. You install it with:

```bash
npm install -g @quickdesign/cli
quickdesign init
```

According to the skill, the CLI works in Claude Code, Claude Desktop, terminals and scripts.